**When two eval scores can be compared**

An eval for an application on the Claude API usually exists to choose between prompts, models or configurations. A difference between two scores supports that choice only under certain conditions.

The first concerns noise. A *rep* is one trial of a test case, and a single rep yields a point estimate with no error bar. Repeated runs of the same setup vary, and a difference smaller than that run-to-run spread is not meaningful. The runner therefore has to support multiple reps, and every reported number has to carry an interval.

The second concerns time. Comparing this month's score with last month's assumes that the measuring instrument stayed the same. Pin dependencies, specify the environment, and version the case set together with the grader, the function that turns an output into a score. Once the grader changes, scores from before the change and scores from after it are not comparable.

The third concerns which model answered. A score served by a model other than the requested one measures nothing, and a silent substitution may not surface anywhere else in the results. Where the provider exposes usage or billing records, cross-check the aggregate against them once.

A last condition decides whether a surprising comparison can be explained. Save the full trajectory for every (case, rep) pair: each message, each tool call and its result, each error, and the grader's own inputs and outputs. With these records an odd score can be traced either to a fact about the model or to a bug in the eval, with no re-run. No other habit does as much to make an eval debuggable.